**Why the law-student plugin asks for a bar jurisdiction and target date**

Working backward from exam day is how Anthropic's claude-for-legal law-student plugin lays out bar preparation. The target date anchors a schedule of MBE (Multistate Bar Examination) sets and essay practice, while the jurisdiction determines which essay subjects are included. A student supplies both details, if known, during the first-run interview, `/law-student:cold-start-interview`. The skill that then builds the schedule from them is `/law-student:bar-prep-questions`.